**Summary tools and transaction tools in the OnePay integration for Claude: a comparison**

The OnePay integration for Claude lists 20 tools, meaning named functions that the integration makes available to Claude. All 20 names start with `get_`, as in `get_user_accounts` and `get_account_features`. Ten of them fall into two families of five, one ending in `_summary` and the other in `_transactions`.

According to its Claude marketplace listing, the integration shows balances for OnePay's Banking, Credit Card, Pay Later, Invest and Crypto accounts. The two families line up against those account types as follows.

| Area | Summary tool | Transaction tool |
|---|---|---|
| Banking | none named with `_summary` | `get_banking_transactions` |
| Credit Card | `get_credit_card_summary` | `get_credit_card_transactions` |
| Pay Later | `get_pay_later_summary` | `get_pay_later_transactions` |
| Invest | `get_invest_summary` | `get_invest_transactions` |
| Crypto | `get_crypto_summary` | `get_crypto_transactions` |
| Rewards | `get_rewards_summary` | none named with `_transactions` |

The families are the same size but do not cover identical ground. The transaction tools match the five account types one for one. The summary tools cover four of those types, Credit Card, Pay Later, Invest and Crypto, and their fifth member is for rewards, which is not among the five account types named for balances. Banking therefore appears by name only on the transaction side, and rewards appears only on the summary side of this pairing.

Both families sit under the same claim in the listing: that OnePay gives Claude real-time access to a user's data, letting that user review their financial life in one place.